The header value `task-budgets-2026-03-13` is one of the Claude API's beta headers. Headers of this kind let a developer use experimental features and new model capabilities before those become part of the standard API. This one is required for task budgets, the advisory token totals that a Messages API request can set for an agentic loop on select models. With the Python SDK it is passed to `client.beta.messages.stream` like this:

```python
betas=["task-budgets-2026-03-13"]
```